**Finding where a sign-in breaks**

Oskar is wiring OAuth into an MCP (Model Context Protocol) server for a library's booking system. Sign-in fails somewhere, and he has been adding print statements to guess where.

The MCP Inspector CLI flag `--oauth-debug` traces the flow for him. It prints each OAuth step to stderr as it runs: protected-resource and authorization-server metadata, client registration, the authorization URL, and the token request and response. Each request and each response gets one `[oauth]` line, so the last step printed is the one that broke. Tokens, codes, PKCE verifiers and client secrets are redacted.

A run whose stored token is still valid makes no OAuth requests, which leaves nothing to trace. Adding `--relogin` deletes the stored OAuth state so that a fresh sign-in is traced:

```bash
mcp-inspector --cli --server-url https://api.example.com/mcp --transport http \
  --oauth-debug --relogin --method tools/list
```